**Q: If I ask Claude to tidy up my Voltn folders, it can also delete the junk, correct?**

No. According to its Claude marketplace listing, the Voltn connector never deletes files or folders. Voltn is a European file sharing and collaboration platform, and the connector does let Claude organize content there in other ways. Claude can create folders, upload notes that it has written, and rename, move and copy files. A tidy-up request could have Claude create a new folder, move unwanted files into it and give the remaining files clearer names, but the connector would not remove anything.